The validate-data skill, part of Anthropic's Data Analyst plugin, includes a catalog of common analytical pitfalls and tells Claude to review an analysis against it systematically. Seven pitfalls are named for this step: join explosion, survivorship bias, incomplete period comparison, denominator shifting, average of averages, timezone mismatches and selection bias. The check is step 3 of the skill's eight-step workflow.